When Claude Code older than v2.1.323 won't let you change models and points to your organization's hooks as the reason, updating Claude Code is the fix. The hooks involved are PreModelSwitch hooks, which run ahead of a model switch and may block it or request confirmation. You can recognize this case by the wording of the refusal, which includes `so organization-managed PreModelSwitch hooks could not be checked`.